**Archiving and workflow runs**

Archiving a session is a client action that can end a workflow run (the execution of an agent-written program) in Claude Managed Agents (beta). An archive that succeeds ends each open run with `{"type": "stopped"}`, though the request might return 400 while a run is open. Sent events don't have this power: none of them ends a run. Individual threads of a run are also out of reach, since a client can neither stop one by its ID nor archive one while the run is open.